**Tool names that start with `ant__`**

*Our internal service is nicknamed Ant, and its MCP server has tools called `ant__deploy` and `bash`. Can I declare them unchanged?*

Neither name works as it stands. Claude Managed Agents (beta) reserves two prefixes, `mcp__` and `ant__`, and the `name` of a custom tool (a tool that your own code runs, such as a self-hosted sandbox worker) can't begin with either. A custom tool's name also can't match a built-in agent tool such as `bash` or `read`.

Rename both before declaring them, for example `svc_deploy` and `svc_shell`. The Anthropic SDK's client-side MCP helpers keep the server's names, so the renaming is your job. New names must be unique within the agent and consist of 1–128 letters, digits, underscores, or hyphens.